A DevOps engineer's secret-fetching script works in his terminal, but the remote server it serves won't connect in Claude. The script prints "Fetching secret..." before its result and sometimes asks for a passphrase.

Both habits cause trouble for `oauth.clientSecretHelper` in `managedMcpServers` for Claude Desktop on 3P (third-party). Standard output must be exactly `{"clientSecret": "…"}`, with no other keys or lines, and any other output stops the server from connecting. The script must exit with code `0` within 30 seconds. It runs with no arguments each time the server connects and each time its sign-in is renewed in the background, so it should not prompt the user.

```sh
#!/bin/sh
secret=$(cat /etc/example/client-secret) || exit 1
printf '{"clientSecret": "%s"}' "$secret"
```